`parallel-decide` is a skill in the Parallel plugin for Claude that provides CLI-backed decisions grounded in current web evidence. Its description names three kinds of request that it is meant for: a yes/no probability, a choice among named options, and a score on an ordered scale.